**Method-by-method reference: what `anthropic` Python SDK 1.x does with old arguments**

Structured output constrains a reply to a schema, supplied either as a dict (`{"type": "json_schema", ...}`) or as a type such as a Pydantic model. The table shows how 1.x treats each form of `output_format`.

| Call | Dict value | Type value |
|---|---|---|
| `beta.messages.create()` | Parameter removed | Parameter removed |
| `beta.messages.count_tokens()` | Parameter removed | Never accepted; parameter removed |
| Batch params | Parameter removed | Parameter removed |
| `messages.stream()`, `beta.messages.stream()` | `TypeError` | Works unchanged |
| `messages.count_tokens()` (non-beta) | `TypeError` | Works unchanged |

The `parse()` and `tool_runner()` helpers also keep taking a type.

Every dict case has the same repair: the dict becomes the `format` entry of `output_config`. A call that already sends `output_config`, for `effort` for example, gets the entry added to the existing dict. With `Order` as a Pydantic model:

```python
# 0.x
client.beta.messages.create(..., output_format={"type": "json_schema", "schema": Order.model_json_schema()})

# 1.x
client.beta.messages.create(..., output_config={"format": {"type": "json_schema", "schema": Order.model_json_schema()}})

# 1.x, usually better
client.beta.messages.parse(..., output_format=Order)
```

A `TypeError` from these methods has a second possible origin. `messages.create()`, `messages.stream()`, `messages.parse()`, their `beta.messages` counterparts and `beta.messages.tool_runner()` have all dropped the sampling arguments `temperature`, `top_p` and `top_k` from their signatures. A call such as `client.messages.stream(..., output_format=Order, temperature=0.2)` therefore fails on `temperature`, while its `output_format` is valid.